The code modernization plugin has `assess`, `map` and `extract-rules` commands that mine business rules with source citations, which engineers can then review. Anthropic's September 23, 2026 guide "How to prepare for AI-driven code modernization projects" mentions them while saying that Claude can do much of the discovery on a legacy codebase by mapping dependencies and documenting workflows that nobody remembers building. The guide adds a caution: Claude's discovery alone may not capture how a legacy system fully behaves. Interviews with business users and developers, and internal documentation, can fill those gaps.